A plant manager learns that a prospective job asks for something her shop cannot make as drawn, yet she has reasons to send a price and open a conversation with the customer. She wants to know whether that is allowed and what the customer paperwork will carry.

The intake form contract of the claude-for-manufacturing plugin flags such a job with `hard_disqualifier_stopped: true`, meaning the plant cannot build it as specified. The `quote-build` skill, which consumes the form in the RFQ-to-quote chain, does not block outright in this case. It quotes only on an explicit override, and it carries the disqualifying constraint onto the exclusions list. Without an override no quote is produced, and with one the limitation appears among the quote's exclusions.